A UX designer has sat through many slide decks about AI features and still cannot picture how one looks inside a working product. Before sketching screens for her own team, she wants to watch real software being used.

She can see that in Anthropic's on-demand webinar "Building Products on Claude Opus 4.7," which includes two live product demos. Solve Intelligence and Blitzy demonstrate how they integrated Claude into their products, and Anthropic says the demos come "with real workflows and real results." The two companies' uses of Claude span intellectual property and the full software development lifecycle, so she gets examples from more than one domain.

To watch, she opens the webinar's page on claude.com. The company speakers are Sanj Ahilan, co-founder and Chief Research Officer at Solve Intelligence, and Sid Pardeshi, co-founder and CTO at Blitzy.